**Don't I need to send an error result for a denied custom tool call?**

*I've always answered every tool call so that nothing is left hanging. In my TypeScript client for Claude Managed Agents, I planned to reply "permission denied" whenever an `agent.custom_tool_use` event has `evaluated_permission: "deny"`. Is that the right move?*

Drop that reply. When the event already arrives with `evaluated_permission` set to `deny`, the server answers the call itself. Your client doesn't run the tool and doesn't send a `user.custom_tool_result` for it. In practice, a `switch (event.evaluated_permission)` needs working cases only for `allow`, where you run the tool and return its output, and `ask`, where you send a confirmation first. A denied call passes through with no action, and the loop moves on to the next event.